**How do I find out which event names an organization webhook endpoint will take? I guessed `external_key.broken` and got rejected.**

Read the error body of that rejection. In organization webhooks (beta on the Claude API), a request whose `enabled_events` includes an event type that organization webhook endpoints don't accept returns a `400`, and the error message lists the accepted types. A single unaccepted type in the list is enough to trigger it.

For customer-managed encryption keys, the names are `external_key.failed` and `external_key.recovered`:

```json
{
  "enabled_events": ["external_key.failed", "external_key.recovered"]
}
```

When you send this in an update, remember that `enabled_events` replaces the endpoint's whole list, so include every type you want to keep.